The `/draft-response` skill in Anthropic's customer-support plugin sets follow-up timing for meetings, check-ins and bad news. For post-meeting action items, its cadence says to send notes within 24 hours and then check again at the deadline. General check-ins happen as needed for ongoing issues. After delivering bad news to a customer, the agent follows up 1 week later to check on impact and sentiment.